# How nesting organizes the Managed Agents SDK

The SDK surface of Claude Managed Agents (beta) is a tree. Top-level resources hang from `client.beta` in Python and TypeScript, or from `client.Beta` in Go, and dependent resources are reached through their parent. Knowing the parent is often enough to find a method.

Credentials belong to vaults. There is a `client.beta.vaults` group for the vaults themselves, and beneath it `vaults.credentials` offers `create`, `retrieve`, `update`, `list`, `delete`, `archive` and `mcp_oauth_validate`. In Go that path reads `Vaults.Credentials`, where creation is `New`, retrieval is `Get`, and the validation method is `McpOauthValidate`.

Work for self-hosted environments belongs to environments. Python and TypeScript reach it at `client.beta.environments.work`, through `poller`, `stats` and `stop`.

Resources attached to a session belong to sessions, and their first verb is unusual: `sessions.resources.add` takes the place that `create` holds elsewhere. Go lists the group as `Sessions.Resources.Add`, `Get`, `Update`, `List` and `Delete`, with no `Archive`.

Versions belong to the thing they describe. An agent's versions come from `agents.versions.list`, and memory versions come from `memory_stores.memory_versions`.

```
client.beta.vaults.credentials.mcp_oauth_validate
client.beta.environments.work.stats
client.beta.sessions.resources.add
client.beta.agents.versions.list
client.beta.memory_stores.memory_versions.list
```

Deployment runs are the case that does not nest. They sit beside deployments, at `client.beta.deployment_runs` in Python and `client.beta.deploymentRuns` in TypeScript, with `list` and `retrieve`.